Five figures sit on each line of a proposed reorder in Anthropic's Small Business plugin: sales velocity, days of cover, lead time, quantity and cost. Claude is also directed to present the dollar total and how many items are close to running out. With these in view, and before any purchase order or email has been drafted, the owner can accept the list, cut lines from it or adjust amounts. This checkpoint is the buy-list gate in Step 1 of the `restock` skill.